**By the time `session.status_idled` reaches my Claude Managed Agents webhook, can I take it that the grading notification has already come through?**

You can't. Anthropic gives no ordering guarantee for Managed Agents webhooks, so `session.status_idled` may arrive before `session.outcome_evaluation_ended`, the event for the outcome grader finishing an iteration. Likewise, a `.deleted` event can land ahead of the `.archived` event for the same resource.

Treat a delivery as a prompt to look, and let the fetched resource decide your application's state. With the Python SDK, where `event` is the parsed webhook:

```python
session = client.beta.sessions.retrieve(event.data.session_id)
```

A `.deleted` event is the exception to fetching: no object is left, so treat that event itself as final.